Amira Learning selected Claude for its Amira reading tutor after rigorous testing, according to Anthropic's case study, which does not name the Claude model version tested. Chief AI Scientist Ran Liu said, "We conducted extensive benchmarking across a variety of commercial and open-source models and found that Claude performed exceptionally well." Human content experts evaluated the quality and educational value of the generated dialogues, and Claude consistently earned high scores from them.